"Can it only find things, or can it also tell me more about one of them?" asks a science journalist who is preparing an article on open machine learning work. She is considering the Hugging Face listing in the Claude marketplace, which provides access to Hugging Face Hub information and Gradio AI applications.

The tool names answer her question, because both kinds appear among the ten tools listed. Five are search tools: `space_search`, `model_search`, `paper_search`, `dataset_search` and `hf_doc_search`. Two are details tools: `model_details` and `dataset_details`.

Models and datasets therefore each have a pair, one search tool and one details tool. The other three search tools, `space_search`, `paper_search` and `hf_doc_search`, have no matching details tool in the list. To get these tools, she uses the "Add to Claude" button at claude.com/marketplace/plugins/hugging-face.